**Is the `Name <address>` format accepted in the mail settings of self-hosted Claude Managed Agents?**

No. The name in front of the angle brackets is a display name, and it isn't allowed for the sender or for the recipients. `mail.from` can't include one, and neither can any entry in `mail.recipients`. A value such as `On-call <oncall@example.com>` has to be reduced to the bare address:

```yaml
mail:
  host: smtp.example.com
  from: cma-server@example.com
  recipients:
    - oncall@example.com
    - platform@example.com
```

Both settings are required for email and have no default. On Docker Compose and Kubernetes they belong in the settings file, and you restart the server after editing it.